"Be explicit about file paths" is prompting guidance for the Claude API's text editor tool (`str_replace_based_edit_tool`), the tool that lets Claude view, create and edit text files. It asks you to spell out paths clearly when needed, and it matters most when several files are involved or when files sit in different directories. "Review my helper file" is a less helpful prompt than "Can you check my utils/helpers.py file for any performance issues?"